**I remember seeing that Inscribe got fraud reviews down from half an hour to about a minute and a half using Claude. Is that right?**

Yes. Anthropic's case study on Inscribe reports that fraud review time dropped from 30 minutes to 90 seconds with Claude, which it describes as a 20x reduction. Inscribe is a financial services company that builds Claude-powered AI Risk Agents, software that automates fraud detection, document verification, and risk analysis for banks and fintechs. The figure also gives the case study its headline: "Inscribe cut time spent on fraud review 20x with Claude."